To close a setup ticket, an intern at a drone-mapping company must show that the agent's commands run in an isolated pod on the cluster and not on anyone's laptop.

A first test session on a new self-hosted Claude Managed Agents Kubernetes install gives that evidence. The intern follows three quickstart steps with the `ant` CLI: create an agent, start a session, and ask the agent to run a command. When starting the session, the quickstart's `compose-sandbox` is replaced with `default`, the environment that the Helm charts create.

The agent replies with the hostname of the pod that ran the command. In another terminal, a pod of that name appears beside the dispatcher's:

```bash
kubectl -n cma get pods
```

By default the pod goes away about 5 minutes after the agent's turn ends. If it is missing, asking the agent to run `hostname` again is the fix. Ctrl+C leaves the chat.